DIR/state.md is the state file in the run directory DIR of a `/math-proof:siege` run, part of the math-proof plugin for Claude Code. It records the protocol (math-proof siege), the seven settings ESC_ROUND, WAVE, WAVE_DEEP, MAX_ROUNDS, MIN_ROUNDS, REFINE_STEPS and MAX_COMMIT with the values in force, a mark on any that the invoking message overrode, and the current phase. The first phase written is "phase: round 1 plan, attempt 1". On a resume its recorded values govern, and if the new invocation gives different settings the user sees a one-line notice while the run continues.